How could an OAuth access token show up in a Claude Managed Agents session history? The MCP server that received it can put it in a tool result, and tool results become part of that history. The same server is also able to use the token itself or forward it. For this reason, a self-hosted deployment using workload authorization grants (beta) should list an MCP server only when its operator is someone you trust.